Eight characters separate a working install from a failing one at a laundromat chain. Its developer, connecting Claude to a machine-status MCP server on Kubernetes, kept the form's prefilled address and now gets authentication failures.

The setup is MCP tunnels on Claude Platform (research preview, access by request), installed with the Anthropic Helm chart using Workload Identity Federation. The Claude Console's federation-rule form suggests the audience `https://api.anthropic.com`. The chart's default audience is `api.anthropic.com`, with no `https://`. Authentication fails unless the two strings match byte-for-byte.

Either side can change. She can set the rule's audience to `api.anthropic.com` and leave the chart alone. She can instead keep the rule and set `api.wif.audience` in `values.yaml`:

```yaml
api:
  wif:
    audience: "https://api.anthropic.com"
```

She makes one of these changes, since making both would swap the strings and leave them mismatched.